**Q: I'm new to Claude Code and nervous about `claude purge`. Does it delete the moment I press Enter? What if I mistype the path?**

Nothing is deleted right away. Suppose you run:

```bash
claude purge ~/work/my-repo
```

Claude Code prints the full deletion plan and then shows one confirmation prompt, for example:

```text
Delete 3 item(s) for /home/user/work/my-repo from this computer? This can't be undone. [y/N]
```

It deletes the project's stored state only if you answer `y`. Take the warning seriously, since the deletion can't be undone.

If no state matches the path you gave, the command prints an error and exits with status 1. You can avoid typing a path altogether: omit it, and you pick the project from an interactive list.